# Decision Record: Managing Claude Managed Agents Resources in Terraform

**Context.** Our infrastructure repository is already written in Terraform, and we now need to manage Claude Managed Agents resources. Two tools can do it: the Anthropic CLI's `ant apply` and the Anthropic Terraform provider. `ant apply` is the recommended route for a project with no Terraform, which does not describe this repository.

**Decision.** We adopt the provider and declare it in the root module:

```hcl
terraform {
  required_providers {
    anthropic = {
      source  = "anthropics/anthropic"
      version = "~> 0.3.0" # replace with the newest minor version on the Registry
    }
  }
}
```

**Rules that follow.**

1. The source address is always `anthropics/anthropic`, the only official one. Providers execute with the credentials of whoever runs them, so reviewers reject any similar-looking name.
2. The `version` line lives in the root alone. Whoever creates the root checks the Terraform Registry and substitutes the newest minor version for `0.3.0`.
3. Any module that uses the provider carries its own `required_providers` entry with the same `source` and no `version`. If one is missing, `terraform init` looks for `hashicorp/anthropic` and stops.
4. Laptops and pipelines run Terraform 1.11 or newer, the minimum for write-only secrets.
5. `.terraform.lock.hcl` is committed.

**Consequences.** The provider is in beta, so we expect breaking changes and review each upgrade as its own change. Other repositories of ours that have no Terraform should use `ant apply` and are not covered by this record.